An empty YAML file is open on the screen of a developer building a board-game rules assistant. She has to tell the agent server on her Kubernetes cluster where its images and database are, and she knows that her PostgreSQL server doesn't store passwords as SCRAM.

For a new install of self-hosted Claude Managed Agents, these settings go in `cma-server-values.yaml`, which the `cma-server` Helm chart reads:

```yaml
earlierNames: false
release: 1.2.3
image:
  registry: us-docker.pkg.dev/my-project/cma
database:
  url: host=10.20.0.5 port=5432 user=cma_server dbname=cma_server sslmode=require require_auth=scram-sha-256
environments:
  - name: default
    namespace: cma
```

`earlierNames: false` is the setting for a new install. She replaces the registry with the one that she pushed images to, the address with her database's, and `release` with her image tag's version. Because her database doesn't use SCRAM, she leaves `require_auth=scram-sha-256` out of the `url`. The `environments` entry names the environment `default` with the namespace `cma`.